**Out of curiosity, did the engineers at Anything say why Claude is their default model? Was it purely about code?**

Code was the main driver, though not the only one. Ahmad Jiha, a software engineer at Anything, said in Anthropic's case study: "Anthropic's specific focus around coding abilities is what drove Claude to the top for us." He then pointed to how the models come across to the people using the product: "The warmth and personality of Claude models resonates with our users. That's why we default to Claude in the product." Many of the people building apps on Anything have never written code.